**Q: How much coding quality do I lose by running Claude Opus 5.5 below `high` effort?**

Anthropic measured this on its subset of SWE-bench Pro, a benchmark of long-horizon software engineering tasks. Effort is the setting that trades cost for intelligence on a request. With `high` as the baseline, Claude Opus 5.5 gave these results:

- At `medium`, its default, it scored about 2.5 points lower for about 70% of the cost per task.
- At `low`, it scored about 8 points lower for about a third of the cost.

Each setting averages two runs from September 19 to 20, 2026, and the ratios come from unrounded costs. Since the benchmark is public and models might have seen its tasks in training, check both steps on your own coding tasks before choosing one.